**Where each piece of a Claude Code install lands (macOS and Linux)**

The launcher you run as `claude` goes in `~/.local/bin/`, and every version that Claude Code downloads is kept in `~/.local/share/claude/`. The install command places its downloaded binary in `~/.claude/downloads/`, while staged downloads use `~/.cache/claude/`. Lock files live in `~/.local/state/claude/`. The record of how Claude Code was installed is written to the global config file, `~/.claude.json`. When the installer prints `Added to PATH`, it has also put a `PATH` line in a shell startup file such as `~/.zshrc`. These are the defaults, and XDG variables or `CLAUDE_CONFIG_DIR` can relocate several of them.